# What the three tier worksheets share, and where they may differ

The `k12-lesson-differentiation` skill, published in the GitHub repository anthropics/k12-teacher-skills, adapts an existing lesson into versions for students below, at and above proficiency level. Claude first writes one file, `differentiation.json`, and makes four documents from it: a teacher plan and three tier documents, all listed in the file's `documents` array.

The governing constraint is rule R6: the same context and the same core tasks across tiers. Under R6 the three tier documents are allowed to differ only in their scaffolding blocks and their extension blocks.

Task wording is held steady by a registry. Content used in more than one document is stored once in the file's `shared` block, and each tier document retrieves its task text through a `from_shared` block. Re-typing a task, rewording it or splitting it into a document's own blocks is forbidden, so the plan and all three tiers match word for word. The skill's stated reason is that reworded tasks drift apart in revision.

Work meant for one tier alone therefore has to be added rather than edited in. The Above extension, or a sub-question only the Above tier answers, gets its own headed block, and the shared task text stays untouched. Further rules govern the parts that vary: scaffolds for the Below tier follow R4, the Above-tier extension has to pass the quality test in R7, and every student-facing block is subject to the asset framing rules in `references/output.md`.

Styling follows a similar pattern on the Word path, where a renderer turns the file into documents block by block. The top-level `theme` covers all four documents, although an individual document can still carry a `theme` override.